# Decision guide: where to put an EFS customer-owned S3 bucket

Customer-owned storage, part of the Enterprise Frontier Safeguards (EFS) beta on Claude Platform, holds a workspace's Sealed Safety Data in a bucket that you own. Four placement decisions come before creating that bucket in Amazon S3.

**Dedicated or shared AWS account?** Anthropic recommends a dedicated account that holds only this bucket and that no other Anthropic organization has used for customer-owned storage. Sharing is permitted: several buckets can live in one account, even when they belong to different Anthropic organizations. Before sharing, look at who works there. A person who can create IAM roles in the account, or who has wide Amazon S3 and AWS KMS permissions, can read your Transcripts and Safety Case files, delete files, and cut off Anthropic's access.

**What can be shared inside the account?** Two organizations cannot share a bucket or a KMS key, because each needs its own. Every bucket also needs a separate CloudFormation stack, or a separate folder if you deploy with Terraform.

**Can an existing Bedrock bucket be reused?** No. A bucket used for Enterprise Frontier Safeguards on Amazon Bedrock must not double as this one.

**Which region?** The bucket and its KMS key go in one of seven regions: `us-east-1`, `us-east-2`, `us-west-2`, `eu-central-1`, `eu-west-1`, `ap-northeast-1`, or `ap-southeast-2`. The recommended choice is `us-east-1`. The decision is permanent, since a bucket's region can't be changed afterward. Its effect is limited to where AWS stores the bucket's objects. Picking `eu-west-1`, for example, does not move model inference or change where Anthropic processes your data.